**Skipped, unreliable, or slow label reads (Inference hooks file checks, beta)**

Anthropic sometimes has no dependable answer about the Microsoft Purview labels on a file uploaded in a Claude Enterprise organization. A read that broke, was skipped, or produced an answer Anthropic couldn't rely on is reported to the AI security server with `reason` `failed`. An upload route that doesn't read labels at all yields `not_supported`. A read that outlasts the 1 second Anthropic waits yields `time_limit`. All three appear in the file frame under the same `sensitivity_labels.type`, which is `not_checked`.